The asset with the largest net fiat mismatch, whether positive or negative, appears first when Claude displays TRES Finance reconciliation gaps, because the collapsible per-asset sections are ordered by absolute net fiat gap from highest to lowest. Users can narrow the view by searching or by filtering on direction or platform from the toolbar. A badge like `Filtered: ETH, USDC` is displayed there whenever the results were limited to requested assets. This arrangement is specified for the HTML dashboard of `tres-recon-gaps`, a skill in the TRES Finance plugin for Claude Code.